**Adaptive thinking versus extended thinking: same thing?**

*I used `budget_tokens` with an older Claude model. Now I keep seeing "adaptive thinking" next to Claude Opus 5.5. Is that just a rename?*

They are two different modes. Extended thinking is the manual mode on earlier Claude models, where you set the thinking budget yourself with `budget_tokens`. Adaptive thinking hands that decision to the model: it determines how much to think, and you steer it through the effort parameter.

Claude Opus 5.5 uses adaptive thinking, always on, with no way to turn it off. The control for thinking depth on Claude Opus 5.5 is therefore effort, which defaults to `medium` on the Claude API.